**Symptom: the MCP tunnel setup binary won't issue a new token**

This entry concerns MCP tunnels for Claude Platform (research preview) on Docker Compose with programmatic access. You ran `docker compose run --rm setup` to rotate the tunnel token, and the rotation didn't happen. Work through these checks.

1. **Did `--token-version` change?** The setup binary refuses to rotate when the value matches the previous one. Open `docker-compose.yaml`, find the `setup` service's command and raise the integer, for example from `--token-version=1` to `--token-version=2`. Make the edit in the file, not on the command line, so that future runs of the setup component see the new number.
2. **Is the identity token fresh?** The OIDC JWT in `ANTHROPIC_IDENTITY_TOKEN` from install time will have expired. Mint a new one.
3. **Are the Workload Identity Federation identifiers set correctly?** The rule ID and organization ID are needed. `TUNNEL_ID` belongs only if you set it during install, and `ANTHROPIC_WORKSPACE_ID` applies if the rule is workspace-scoped.
4. **Are you in the right directory?** Upgrade commands run from inside `mcp-tunnel/`.

After editing the file, run the whole sequence. The last two lines load the new token and restart the cloudflared container with it.

```bash
# export TUNNEL_ID=tnl_...   # set only if you set it during install
export ANTHROPIC_FEDERATION_RULE_ID=fdrl_...
export ANTHROPIC_ORGANIZATION_ID=00000000-0000-0000-0000-000000000000
# export ANTHROPIC_WORKSPACE_ID=wrkspc_...   # if your rule is workspace-scoped
export ANTHROPIC_IDENTITY_TOKEN=...

docker compose run --rm setup

export TUNNEL_TOKEN=$(sudo cat data/tunnel-token)
docker compose up -d cloudflared
```